**Cowork session locations**

Cowork sessions on Claude Team and Enterprise plans run in one of two places. Sessions in the cloud run members' tasks on Anthropic's infrastructure instead of on their own machines. Local sessions run Claude's work on the user's computer, and code in a local session executes inside an isolated virtual machine. Owners of these organizations decide where Cowork tasks run.